When an agent in Claude Managed Agents needs extra or substituted tools in a self-hosted sandbox, the default worker setup is not enough: out of the box, the SDK's `EnvironmentWorker` executes the built-in toolset. Customization happens one level down, in `tool_runner()`, which receives the tools you prepare. Those come from the beta toolset helper, spelled `betaAgentToolset(env)` in the TypeScript SDK and `beta_agent_toolset(env)` in the Python SDK, combined with `AgentToolContext(workdir=, client=, session_id=)`.